The `/portfolio-status` skill of Anthropic's litigation-legal plugin covers only active matters by default, leaving out any with `status: closed`. Five flags change what the rollup includes:

- `--all` includes closed matters.
- `--risk=high` filters by risk band and also accepts `critical`, `medium` or `low`.
- `--stale` keeps only matters whose `last_updated` is more than 30 days old.
- `--type=employment` filters by matter type.
- `--owner=[name]` filters by business, HR or comms owner.